`thinking_delta` events carry the text of a thinking block in a Claude Messages API stream, and with `display: "summarized"` that text is a summary of Claude's reasoning. On Claude Opus 5.6 and Claude Sonnet 5.6, the summary is sent once the reasoning has ended, not while it is under way. Applications should plan for a pause before the summary. Any `thinking_delta` that arrives during that pause is empty.